A platform engineer at a manufacturer runs Sisense on the company's own infrastructure. Colleagues want to query that data from Claude, and one of them has sent him the marketplace page for Sisense MCP, the connector between Claude and Sisense analytics, with a note saying to press the button.

The button won't work for him. "Add to Claude" works only for Sisense Managed Cloud. Self-hosted Sisense customers take a different route: they add a custom connector and give it their own `/mcp` URL. Sisense's documentation for this is at:

```
https://docs.sisense.com/main/SisenseLinux/mcp-connect-ai-agent.htm
```

Which path applies therefore depends on where Sisense runs. A team on Sisense Managed Cloud uses "Add to Claude", while this engineer's self-hosted team sets up the custom connector.